Running `recalc.py` is the required step before handing over a Leveraged Buyout (LBO) workbook that was produced as a standalone .xlsx file, with no live Excel session. In that situation the workbook is written with Python and openpyxl, and calculated cells are given formula strings:

```python
ws["D20"] = "=B5*B6"
```

This sequence, formulas first and `recalc.py` ahead of delivery, is what Claude is instructed to follow by the lbo-model skill, found in the model-builder agent plugin of Anthropic's GitHub repository anthropics/financial-services.